**The failure mode of keep-alive refreshes**

Keep-alive refreshes hold a 5-minute prompt cache entry open on the Claude API only if they complete; when one times out, the entry can expire before the next turn. This happened in run 3 of Anthropic's Claude Sonnet 5.5 triage test with 6-minute pauses before every turn. Two of 39 keep-alive requests timed out, cache writes reached 214,000 tokens where runs 1 and 2 wrote 80,000 to 85,000, and the session cost 38% more than run 3's 1-hour session.